The status page for a small newsroom's transcription tool shows green, yet every interview a reporter uploads fails. The operations technician on call opens the running configuration and finds that the Zoom credentials hold these literal strings:

```
${ZOOM_API_KEY}
${ZOOM_API_SECRET}
```

Those are placeholder values, not real credentials. The Scribe runbook in the partner-built Zoom plugin for Claude warns about exactly this case when it covers credentials for Zoom Scribe, Zoom's file and storage transcription service. It says to reject such placeholders because "They can make a naive health check look configured while every real call still fails." The technician replaces the strings with the real Build-platform issuer credential pair and changes the health check so that it rejects values like `${ZOOM_API_KEY}` and `${ZOOM_API_SECRET}` rather than counting them as configured.